**Getting on-brand business cards and flyers**

A shop owner who needs a business card and a storefront flyer in the look of an existing brand can have them generated in a conversation with Claude. The finished marketing materials match the branding guidelines supplied and arrive ready to print or edit. This works because Claude combines image reading, interpretation of design references and code writing.